**Combining conditions and ordering results in a Notion query**

Two levels is the nesting limit when conditions are combined in a Notion API query. The combinations are written `{"and": [c1, c2, ...]}` or `{"or": [c1, c2, ...]}` and are known as compound filters. Ordering is specified separately. Results can follow a property, as in `[{"property": "Name", "direction": "ascending"}]`, or a timestamp, as in `[{"timestamp": "last_edited_time", "direction": "descending"}]`. Anthropic's notion-api skill in claude-tag-plugins calls these arrays sorts.